**Why latency needs its own search when hill-climbing a Claude app**

Hill-climbing on an eval means running a fixed set of test cases against a Claude-powered app, reading the failures, changing one thing, and running again. This works well for quality, where each change can be tied to its effect. When the goal is lower latency, a dedicated search does better. It measures model, `effort` and thinking together, picks the best of those configurations, and then tries the remaining changes in combination on top of them. A loop that alters one thing per round cannot test such combinations.

The ordinary loop still has two jobs in latency work. It provides saved state on disk, so the effort survives interruptions and keeps a history. It is also the tool for climbing prompt-text changes, once the latency search has fixed the model and the effort level.

Where the two methods disagree, the rules of the latency work win. Quality is held to the bar that the user set for the latency project. The loop's usual test, "within noise of baseline", gives the same answer only if the user named no bar. The tasks that the latency work set aside and its final re-run also remain in force inside the loop.

Timed runs change as well. They use a fixed concurrency, meaning a set number of cases in flight at once, in place of a concurrency pushed to its maximum.